**Q: C# code for saving Managed Agents session files to disk?**

List the session's files, skip those that can't be downloaded, and copy each download into a local file:

```csharp
var outDir = Directory.CreateDirectory(Path.Combine("session_files", session.ID));
var files = await client.Beta.Files.List(new() { ScopeID = session.ID, Betas = ["managed-agents-2026-04-01"] });
await foreach (var file in files.Paginate())
{
    if (file.Downloadable != true) continue;
    using var download = await client.Files.Download(file.ID);
    await using var target = File.Create(Path.Combine(outDir.FullName, file.ID));
    await (await download.ReadAsStream()).CopyToAsync(target);
}
```

Note the two different paths in the Claude C# SDK: the session-scoped listing for Managed Agents (beta) goes through `client.Beta.Files`, and the download goes through `client.Files.Download`. The check `file.Downloadable != true` filters out anything not marked downloadable, and `ReadAsStream()` supplies the content for `CopyToAsync`.